**Microsoft Foundry: hosting option and adaptive thinking**

Microsoft Foundry has two hosting options, hosted on Anthropic and hosted on Azure, and they list different models for adaptive thinking (Claude deciding per request whether to think and how much). Several models appear only under hosted on Anthropic: Claude Fable 5.2, 5.1 and 5, Claude Mythos 5.2, 5.1 and 5, Claude Opus 5.6, Opus 4.7 and Opus 4.6, and Claude Sonnet 4.6. None of these is listed for hosted on Azure.